A new hire in customer success writes a reply to a client by working down the company's writing rules one at a time and adding a sentence for each. Every rule is met, yet the message reads as if it were bolted together. The brand-voice-enforcement skill in Tribe AI's Brand Voice plugin for Claude Cowork names this mistake "Rigid enforcement over natural flow."

The skill's reasoning is that brand guidelines are principles, not a checklist, and that content should feel natural rather than mechanically assembled. In practice, when a brand trait is missing from a draft, the skill says to find a natural place to express it, and it notes that not every attribute needs to appear in every piece. The new hire can drop the forced sentences and let the guidelines shape the reply as a whole.